**Q: Since Remote Control runs Claude Code on my own laptop, I assume the conversation never leaves my machine. Correct?**

That's only true for part of it. Code execution and filesystem access do stay on your machine. The session transcript does not: while Remote Control is connected, your messages, Claude's responses, and tool activity are stored on Anthropic servers.

That stored copy does two jobs. It keeps the conversation in sync across the devices you use, such as your terminal, a browser at claude.ai/code, and the Claude mobile app, and it lets the session reconnect after a network drop. Stored transcripts are retained under the Data usage policy.